**`advisor_20260301` as one entry in `tools`**

`advisor_20260301` is the type of Claude's advisor tool, a beta Messages API feature (header `advisor-tool-2026-03-01`) through which a faster executor model consults a higher-intelligence advisor model mid-generation. It composes with other server-side tools, such as web search, and with client-side tools that a developer defines. Every one of them is listed in the same `tools` array. Within one turn the executor may run a web search, ask the advisor for guidance and invoke a custom tool, and the plan the advisor returns can shape which tool comes next.